**Do I need both `id` and `label` on a hillclimb metric? They seem redundant.**

Only `id` is required of the two, and they do different jobs. In a `hillclimb/v2` `state.json`, a `Metric` describes something each example is graded on. Its `id` is the key under which scores are stored in `scores{}`. The `label` is the display name, and it defaults to the `id` when omitted. A separate label pays off when the id is long, because the report's legend has limited width and truncates with an ellipsis. Keep labels to 14 characters or fewer:

```json
{ "id": "citation_accuracy", "label": "Citations", "kind": "binary" }
```

Without the label, the 17-character `citation_accuracy` would be used and would exceed that guideline.